**Log says "served by" on a request nobody answered**

*TypeScript, Claude API, `claude-fable-5-2` with beta `fallbacks: [{ model: "claude-opus-4-8" }]`. I log `response.model` as the server whenever a fallback ran. One such response has `stop_reason: "refusal"`. I thought a fallback running meant success.*

A fallback running means only that the declined request was re-run on another model, and that model can refuse as well. When the final response has `stop_reason: "refusal"`, the whole chain refused. Report `response.model` as the serving model only when both conditions hold:

```typescript
const fallbackRan = (response.usage.iterations ?? []).some(
  (entry) => entry.type === "fallback_message",
);
if (fallbackRan && response.stop_reason !== "refusal") {
  console.log(`Served by ${response.model}`);
}
```

For the refused case, `response.stop_details` holds the `category` and `explanation`.